**Q: I assumed the canva-creator calendar reuses one design format and one message across every channel. Is that how the boutique example does it?**

No, the posting calendar in the canva-creator skill's worked example, from Anthropic's small-business plugin, varies both. Asset type follows the channel: Instagram feed rows get square posts, Facebook feed rows get landscape posts, and Instagram story rows get story assets. The caption angle, meaning the approach each caption takes, also changes from post to post. The six rows shown use product intro, social proof, offer urgency, education, brand story and lifestyle. For the sample boutique, the education angle on Jun 9 is "3 ways to style the linen midi", and the lifestyle angle on Jun 13 is "your Saturday, sorted".